**Q: If a participant enrolls with a chronic condition and it gets worse during the trial, I'd count that as an adverse event even if the drug isn't to blame. Does the clinical-trial-protocol skill agree?**

It does. The skill in Anthropic's healthcare plugin (anthropics/healthcare) states that worsening of a pre-existing condition is an adverse event (AE). It uses the ICH-GCP definition: any untoward medical occurrence in a participant administered a pharmaceutical product or medical device, whether or not related to treatment. That includes unfavorable signs, symptoms or disease temporally associated with use of the intervention. In subsection 8.3.1, Claude also lists 5 to 10 anticipated AEs for the intervention and specifies how to distinguish AEs from expected disease symptoms.